**Do removals count toward the size of a tagging request?**

Yes. A Claude Admin API request that sets 10 project tags and removes 55 names 65 tag keys, one more than the 64 that a single request to set tags may name. The same number appears in an unrelated cap of this beta feature: an organization may have at most 64 active tag keys. Value lists are far roomier, with a ceiling of 250,000 active values per tag key's list.